Staff at a university library keep hearing that students can't find pages on the library site. The web coordinator has to reorganize the menus, and he would like the decision to rest on evidence from students.

His problem is one of information architecture, meaning how a site's content is organized. For information architecture decisions, the user-research skill in Anthropic's Design plugin (knowledge-work-plugins repository on GitHub) names card sorting as the best-suited method. The skill gives card sorting a sample of 15-30 participants and a time of 1 week.

The coordinator's plan follows from those figures: recruit between fifteen and thirty students and block one week for the study. He needs more people than the 5-8 that the skill lists for usability testing, which serves a different purpose, the evaluation of a specific design or flow.